A sales manager at a logistics software firm is meeting a small private manufacturer next week and wants to know who surrounds it: who buys from it, who supplies it, who it works alongside and who it fights for business.

The Sales/Business Development tear sheet, a meeting briefing defined in the tear-sheet skill of the S&P Global plugin (anthropics/financial-services repository), covers this in its Key Relationships & Ecosystem section. That section consists of four labeled lists: Customers, Vendors / Technology, Partners and Competitors. Each list holds 3-5 names with one-line descriptors, so the rep can understand the prospect's world and identify angles.

Results can be sparse for smaller or private companies. If relationship data isn't available, the skill tells Claude to note "Relationship data not available" and move on.